Rafael's Claude Code plugin generates a database migration file several hundred lines long. He has a second model read the whole file and say whether it contains the required index statement, and the verdict keeps flipping from run to run.

For long output like this, `claude plugin eval` (Claude Code v2.1.269 or later) works better with a `regex` grader over the file's contents. A grader is a pass/fail check on what Claude produced. The `llm` type Rafael was using asks a judge model, whose answer varies more the longer the text is. A `regex` grader checks the whole file the same way every time.

He changes the grader's frontmatter to `type: regex`, aims it at the generated file's contents, and writes a pattern for the index statement. Because `regex` is computed without a judge model, the check also costs nothing.